Custom roles in a Claude Enterprise (claude.ai) organization are read-only in the Admin API, and so are their group attachments, meaning the links between a role and a group. The API reads both but cannot change either. They are managed in claude.ai organization settings, at https://claude.ai/admin-settings.